# Change request returned for revision: EFS bucket cutover

**Requested change.** A workspace uses Enterprise Frontier Safeguards (EFS, in beta) with customer-owned storage, so its Sealed Safety Data goes to an Amazon S3 bucket in our cloud account. The request replaces that bucket through the Admin API in three moves: detach the old bucket, attach the new one, and send real traffic as soon as the call returns.

**Decision.** Returned, for the reasons below.

**1. The detach comes out of the plan.** With the old bucket detached first, new Sealed Safety Data can go to Anthropic-managed storage. The revised order is to register the new bucket, activate it, and send the attach request with the new bucket's ID. This workspace's `transcripts_storage` names the old bucket, so that same request must set it to the new ID.

**2. A returned call doesn't end the change.** Attaching a bucket, like selecting one in the Claude Console, takes effect after a delay, so it has to happen ahead of the traffic that must be stored there. The delay also matters for next month's workspace, which has never had a safety data bucket: until its attach takes effect, its Sealed Safety Data might go to Anthropic-managed storage.

**3. The plan needs an observable signal.** Watch the new bucket for objects arriving under `slab/` or `safeguards-data/slab/`. Anthropic's servers don't all pick up the change at the same moment, so keep to test requests without sensitive data until 10 minutes have passed since the first new object.

**4. That signal won't work twice.** Once this workspace is sending data to the new bucket, fresh objects say nothing about a second workspace's attach. For next month's workspace, ask the Anthropic account team before sending real traffic.